**Tables, review rows and live output in VS Code**

A JSON list of records rendered as a table, one row with a file link for every `/code-review` finding, and older models tucked under "More models" all make output easier to scan. For work running in the background, clicking Show output brings up its live output along with Stop. These changes belong to the new look of the VS Code extension and shipped in Anthropic's Claude Code 2.1.334.